**Concurrent thread limit for one workflow run**

The limit on threads working at once applies to each workflow run in Claude Managed Agents (beta), and its value is 64. A workflow run executes a program written by an agent, and the agents that it starts work in session threads created by the server. Once 64 threads are working in a run, the run creates no more until one of them finishes. The API doesn't guarantee this number.